`ask` is the `evaluated_permission` value that holds a custom tool call in Claude Managed Agents until a `user.tool_confirmation` allows or denies it. Using the SDK session tool runner (Python, TypeScript, Go) to execute calls doesn't change who decides: your own event loop answers each `ask`. The value isn't limited to tools with the `always_ask` policy. A tool whose `permission_policy` is `auto` can return `ask` too, and your loop handles those calls as well.